Every Monday, a warehouse coordinator copies shipment counts from a carrier's online portal. The portal has no connector for Claude, and he would rather not install anything to get help with the chore.

The built-in browser in Claude Cowork, on the Claude desktop app, is meant for handing off the web part of a task like this one. Anthropic gives three examples of what Claude can do with it: fill in a form, pull numbers from a dashboard, or work through a portal that has no connector. His portal matches the third example.

The browser needs no extension and no setup. Nothing is shared from his own browser unless he chooses to share it. He describes the task in Cowork and stays where he is while Claude handles the website steps.